**Q: I'm on a Claude Max plan. A colleague told me I can authenticate the Claude Code Action with an OAuth token instead of an API key, and that I need only one of the two. Is that so?**

Your colleague has it right. When setting up GitHub secrets, the Claude Code Action setup guide says to choose one of two repository secrets for authentication:

- `ANTHROPIC_API_KEY` holds an Anthropic API key, which starts with `sk-ant-`.
- `CLAUDE_CODE_OAUTH_TOKEN` holds a Claude Code OAuth token.

Pro and Max users can generate the OAuth token by running this command locally:

```
claude setup-token
```

Save the resulting token as the value of the `CLAUDE_CODE_OAUTH_TOKEN` secret.